A routing workflow built with the Claude API runs in two steps. Step one is categorization: the application sends the user's input to Claude and asks it to place that input in one of the predefined categories. Step two is specialized processing: the application uses the returned category to select the appropriate prompt template, and that template is used to generate the content.